**Q: Two small things about Claude Code: when did it start saving context by itself, and what's the easy way to copy just one code block out of a reply?**

Both arrived in Claude Code 2.1.59. That release introduced auto-memory, in which Claude automatically saves useful context. You manage it with `/memory`.

Version 2.1.59 also added the `/copy` command. When code blocks are present, it shows an interactive picker where you select an individual code block or the full response. Claude Code 2.1.63 then added an "Always copy full response" option to that picker. Once you select it, future `/copy` commands skip the code block picker and copy the full response directly.